Whether members may run Cowork sessions in Anthropic-hosted remote environments depends on an organization setting for running Cowork in the cloud. The Claude Compliance API logs changes to this setting in its activity feed (`GET /v1/compliance/activities`). Granting members that ability is logged with the type `org_cowork_remote_enabled`, and taking it away is logged with the type `org_cowork_remote_disabled`.